**`Read` deny rules and attachments in Claude Code**

A `Read` deny rule in Claude Code covers attachments as well as file reads. It matches on either the named path or the file that path resolves to, and a matching attachment is left out of the conversation. Four kinds are covered:

- **`@`-mentions** of files or directories. A refused file leaves nothing behind, and a directory's listing omits covered names.
- **Images** whose path is pasted or dragged into the terminal prompt.
- **Changed files** that Claude Code re-reads after they change on disk.
- **IDE context**: the selection and open-file context a connected IDE shares with a terminal session, on a best-effort basis only.